Nobody at the pet-insurance startup remembers switching web access on, yet its claims-summary agent has begun citing web pages. The latest change to the server's settings file only capped the size of fetched pages, in preparation for a later launch.

That change explains it. On a self-hosted Claude Managed Agents server, `web_tools.enabled` (`CMA_WEB_TOOLS__ENABLED`) decides whether agents can use the `web_search` and `web_fetch` tools. Its default is `false`, but the default turns to `true` as soon as another `web_tools` setting is present. `web_tools.max_content_tokens` counts, and so do `web_tools.allowed_domains` and `web_tools.blocked_domains`.

Only the default flips, so the startup can stop relying on it. Writing `web_tools.enabled` as `false` in the settings file keeps the tools off until launch, when the value changes to `true`. Each edit needs a server restart.